The research-agent hosting example in Anthropic's claude-cookbooks repository (`claude_agent_sdk/hosting/`) uses the same agent, the same container image and the same HTTP interface on all three of its deployment tiers: local Docker, Modal and Kubernetes. What differs from tier to tier is only the operational machinery around the container. Every tier conforms to a single interface contract, and the Kubernetes gateway routes against that contract.